**Q: I was going to point a plain uptime ping, no credentials, at `/` on the Claude Tag gateway sample. That's an open health endpoint, isn't it?**

No. The readiness route in anthropics/claude-tag-wif-gateway-sample, reached by `GET /` or `POST /`, is not an unauthenticated health check, and a probe without a token gets 401. Its only job is to confirm that the caller's Claude Tag identity token is valid and maps to a principal. The route ignores the request body and forwards nothing to downstream services. According to the sample's README, it also reveals nothing that a caller cannot already learn from the discovery route, `GET /list-services`.